When the first instruction is already known, a Claude Managed Agents client can skip the separate send that would otherwise follow session creation. The events travel with the create call and are handled in the order listed; if any of them fails validation, no session is created. The field that carries them is the optional `initial_events` array, used here with the Python SDK:

```python
first = {"type": "user.message", "content": [{"type": "text", "text": "Summarize the repo."}]}
session = client.beta.sessions.create(
    agent=AGENT_ID,
    environment_id=ENVIRONMENT_ID,
    initial_events=[first],
)
```